**Q: Does the claude-for-legal template for wrongful termination in violation of public policy give one nationwide rule?**

It does not. The claim-chart skill's element templates in Anthropic's claude-for-legal repository say that this claim varies by state, and they use California's *Tameny* formulation as representative. That baseline has four elements: an employer-employee relationship; termination, or constructive discharge; violation of a fundamental public policy tethered to a statute or constitutional provision; and damages. The third element means that the policy must be tied to a statute or a constitutional provision under this formulation. Since the list follows one state's version and is only a baseline, check the pattern jury instruction or governing statute in your own jurisdiction and edit the elements before mapping evidence.